**What is the PKCE file in the Zoom plugin's OAuth skill actually about?**

That file, `skills/oauth/concepts/pkce.md`, is a concept guide to PKCE, which stands for Proof Key for Code Exchange and is pronounced "pixy". It ships inside the Zoom partner-built plugin in Anthropic's GitHub repository anthropics/knowledge-work-plugins, a Claude plugin for planning, building and debugging Zoom integrations. The guide defines PKCE as a security extension to OAuth 2.0 meant for public clients, meaning apps that cannot securely store a client secret. It covers when PKCE is needed, how the flow runs against the Zoom OAuth server, and how to implement it.